**Two screenshots, two sizes, one set of coordinates**

Kwame tests interfaces by sending Claude a phone screenshot and a desktop screenshot in the same message. The images have different dimensions, and he wonders how a close-up request can say which picture its coordinates belong to.

The Claude Cookbook zoom-tool recipe labels each image in the prompt with its index and its pixel dimensions. Claude can then name the image it wants, through the tool's `image_index` parameter, and use the right coordinate space for it. In the Python code, `views` holds the pre-resized copies that Claude sees, and `pil_to_base64()` is the recipe's encoding helper:

```python
for i, view in enumerate(views):
    content.append({"type": "text", "text": f"Image {i} ({view.width}x{view.height} pixels):"})
    content.append(
        {
            "type": "image",
            "source": {
                "type": "base64",
                "media_type": "image/png",
                "data": pil_to_base64(view),
            },
        }
    )
```

Indexes start at 0, and each label comes directly before its image.